**What should I catch around a Claude stream in Python so an interruption doesn't crash my app?**

Wrap the stream in `try`, collect the text as you go, and catch two error types from the Anthropic Python SDK setup:

```python
import anthropic
import httpx2

client = anthropic.Anthropic()
partial = ""

try:
    with client.messages.stream(...) as stream:
        for text in stream.text_stream:
            partial += text
            print(text, end="", flush=True)
except (anthropic.APIError, httpx2.TransportError) as error:
    print(f"\n[interrupted: {error}]")
```

Replace `...` with your `model`, `max_tokens`, and `messages` arguments. `anthropic.APIError` is raised by an error event in the Messages API stream or by a request that fails before streaming begins. `httpx2.TransportError` signals a dropped connection; SDK versions before 1.0 use `httpx` instead of `httpx2`. Afterward, `partial` holds the text that arrived, ready for resuming.